Configuring click webhooks from Claude involves three operations, each available as a pair of tools. Listing is done with `list_webhooks` or `list_link_webhooks`, subscribing with `subscribe_webhook` or `subscribe_link_webhook`, and unsubscribing with `unsubscribe_webhook` or `unsubscribe_link_webhook`. The six tools are part of the Linkly connector for Claude, Linkly being a platform for link management and analytics.